After several weeks of building automations with Claude, an engineer at a utility company notices that the tool has run into a few odd errors and platform surprises along the way. He would like those lessons written down and passed on, not lost.

He is using Automation Anywhere Code, a plugin from the Claude marketplace, and its "improve" skill handles this. The skill reviews, records and shares what the plugin, which the skill's description calls AA Code CE, has learned from the user's real work.

The listing names what those learnings cover: the errors the plugin hit and their true causes, and the API behaviors, node shapes and platform quirks it confirmed. The engineer uses "improve" to review what came out of his builds, record it and share it. The listing also says the plugin includes a self-improving learnings log.